All 50 states' academic standards are within the scope of one K-12 plugin in the Claude marketplace. Its listing says that connecting it to Claude allows alignment with those standards, their breakdown into granular learning components, and the tracing of learning progressions. The plugin that offers this coverage is Learning Commons.